**Q: Is there anything that can override the `policy.yaml` I give an NVIDIA OpenShell sandbox?**

The gateway can. It is the local OpenShell service that creates sandboxes and keeps their policies and logs, and it has two features that overrule the file. A global policy replaces the policy of every sandbox. Automatic approval adds rules that OpenShell drafts from connections it blocked.

Both features are off by default. The README of the OpenShell self-hosted sandbox demo for Claude Managed Agents, in anthropics/claude-quickstarts, lists them among the limits of what its `policy.yaml` covers.